A plant can end up committed to a tolerance it has never achieved if the job is priced before anyone checks capability. To avoid that, every tolerance on the geometry estimate is compared with what the Plant context shows the plant has demonstrated on that process, before pricing begins. Any tighter tolerance is recorded on the internal sheet with its name, value and capability, and the quote's assumptions plainly state what is quoted. The intake form's `constraint_violations` are carried along too. This ordering is Step 3 of quote-build in Anthropic's Claude for Manufacturing plugin.